A job that needs a 200k-token response exceeds the 128K synchronous Messages API limit of Claude Mythos 5.2. Outputs up to 300k tokens are supported on the Message Batches API for Claude Haiku 5.5, Claude Sonnet 5.5, Sonnet 5 and Sonnet 4.6, and Claude Opus 5.5, Opus 5, Opus 4.8, Opus 4.7 and Opus 4.6. Mythos 5.2 does not appear in that group. With a supported model, the batch request needs the beta header `output-300k-2026-03-24`.